If Anthropic has taken action on someone's Claude account or content as a result of a copyright report, that person has a way to contest it. The starting point is the communications Anthropic sent about the action, which contain the instructions. The routes are an appeal or a counter-notification, with the second offered only where available. Consulting a lawyer is worth considering for anyone unsure whether to appeal or to counter-notify.